To trade response thoroughness against token cost on Amazon Bedrock (bedrock-runtime), a developer can pick from seventeen models: Claude Haiku 5.5; Claude Sonnet 4.6, 5, 5.5 and 5.6; Claude Opus 4.5, 4.6, 4.7, 4.8, 5, 5.5 and 5.6; Claude Fable 5, 5.1 and 5.2; and Claude Mythos 5.1 and 5.2. Claude Mythos 5 is not among them, and no Managed Agents availability is listed for this platform. The trade-off is made in a Messages API request through the effort parameter, `output_config.effort`.